A startup's code-review bot runs on Claude Fable 5.1 and uses about 50 million input tokens and 10 million output tokens a month. The founder wants a smaller bill without giving up room for large repositories or long reviews.

Claude Fable 5.2, the current Fable model, costs $8 per million input tokens and $40 per million output tokens, compared with $10 and $50 on Claude Fable 5.1. At base prices the bot's monthly cost would fall from $1,000 to $800. The headline specifications match: both models have a 1M-token context window, 128K max output and a June 2026 knowledge cutoff. Both also use always-on adaptive thinking, in which the model decides how much to think, and the effort parameter that steers it defaults to `high` on the Claude API for each.